**Briefing: Ontra MCP Server**

*What it is.* The Ontra MCP Server is the plugin Ontra offers through the Claude marketplace. Its listing carries the line "Query your Ontra data directly from any AI tool," and it is described as working with Claude and with other AI tools, so users can retrieve Ontra information without moving back and forth between applications.

*What it answers.* Questions can concern jurisdictions, tax classifications, agreements, people, funds, ownership structures and legal entities held in a user's Ontra data. The listing presents that list as open-ended.

*What it exposes.* The server provides five tools. Their names are `atlas_list_accounts`, `atlas_search`, `atlas_get`, `atlas_discover` and `system_info`.

*What setup involves.* By Ontra's account, getting started takes roughly one minute. The user goes through a quick OAuth flow, signing in with the same credentials used for Ontra.

*Who it suits.* The plugin is aimed at people who already hold Ontra credentials and want to ask about entities, funds or agreements from inside the AI tool they are using, whether that tool is Claude or another one.